**Q: Our requests still carry a thinking setup with a token budget, copied from an older integration. Will current Claude models just ignore it?**

Don't count on that. In one measured migration, a dated budget-tokens shape of thinking configuration was planted in the request, and every current Claude model rejected it outright. The rejection happened at the field level and was verified with probes. No model comparison could run at all until the configuration was re-authored. Before you benchmark anything, check your request parameters against the current API surface and rewrite dated thinking settings. Watch for a quieter case too: the period-correct legacy form that does run everywhere inflates cost without raising an error.